**My results table has one PASS/FAIL cell per case. I'm moving to four runs per prompt for my Claude app's eval. Majority vote to fill the cell?**

Change the cell instead of collapsing the runs. Once an eval uses more than one rep (a repeated run of the same prompt), each case's result is recorded as "k of N reps passed". With four reps, a case reads "4 of 4 reps passed", "3 of 4 reps passed", and so on down to "0 of 4 reps passed". A majority vote would show 3 of 4 and 4 of 4 as the same PASS, which hides the run-to-run variation in model output that the reps were added to measure.